**Planning question: what work lands on my team when an updated version of the Claude model we use comes out, and when our current one goes away?**

Adopting the update is a change you make yourself. Anthropic releases an updated version of a Claude model under a new model ID and does not alter the weights or configuration behind an ID that already exists. A service on `claude-opus-4-7` stays on Claude Opus 4.7 until you switch its requests to another ID, such as `claude-opus-4-8`.

For the second half of your question, track deprecation and retirement ID by ID. Each one has a distinct schedule, whether it carries a date like `claude-haiku-4-5-20251001` or has none like `claude-opus-4-7`, so the timeline of one ID doesn't tell you the timeline of another.